Output as long as 300k tokens is available in beta on the Message Batches API for certain Claude models. Among Sonnet models, those are Claude Sonnet 4.6, Claude Sonnet 5, and Claude Sonnet 5.5; Claude Sonnet 5.6 is not listed. Claude Haiku 5.5 qualifies, as do Claude Opus 4.6, Claude Opus 4.7, Claude Opus 4.8, Claude Opus 5, and Claude Opus 5.5. Batch requests get the higher limit with the beta header `output-300k-2026-03-24`.